Moving traffic from one model version to another frees rate-limit capacity only when the two sit in different pools. Shifting from Claude Fable 5 to Claude Fable 5.1 stays inside one pool, and so does any shift among Claude Mythos 5, Claude Mythos 5.1 and Claude Mythos 5.2. The model with a separate limit is Claude Fable 5.2. Neither it nor Claude Fable 5.1 can be used with Priority Tier.